`issuer_url` on a Workload Identity Federation issuer is treated differently depending on whether Anthropic fetches it. Issuer and JWKS URLs that Anthropic fetches for Claude API federation must be `https`, must be on port 443, and must use a public DNS hostname that resolves to public IP addresses. IP literals are not accepted. In the `explicit_url` and `inline` JWKS source modes, Anthropic compares `issuer_url` as a string, so there the value may reference an internal hostname.